The `check-pod-products` skill, included in the Print on Demand Listings for Etsy plugin for Claude, reviews print on demand (POD) products in Printify. It looks for four problems: standard titles, missing tags, thin descriptions and copied text. It then lists what to fix first. The skill applies when a seller asks which POD products need better text.